A philosophy undergraduate, Renée, has two recurring troubles. When she asks an AI for help with an essay, she ends up adopting its thesis. When she asks about a dense reading, she skims its summary and retains little.

For each trouble, the AI Fluency for Students course on Claude Academy has an example study protocol, which is an instruction telling an AI learning partner how to help with one kind of learning need. For writing, the example is "Help me develop my own arguments through questioning". For reading comprehension, it is "Ask me to explain key concepts in my own words". Renée gives both to Claude, or to her preferred assistant, when she sets it up as a study buddy. Both instructions ask the AI to do the questioning and leave the arguing and explaining to her.